**Q: Am I right that if I push another commit after getting approved, the pull request review crew stops counting that approval?**

Correct. The check `review-crew / people` in Anthropic's pr-review-crew quickstart counts human approvals for the current head, the pull request's newest commit, and an approval of an older head does not count. After your push, the reviewer has to approve the new head. Two related rules apply. A later request for changes takes an approval back, since only a reviewer's latest review matters. Bots never count, so an approval from a bot account does not move the check toward the number of people it needs.